**Routing MCP webhook deliveries without a secret identifier**

A webhook receiver needs to tell which subscription an incoming POST belongs to, and the MCP Events Extension (SEP-3415, created 2026-10-05) gives it a handle that grants no access. Logging the handle is allowed, and learning another tenant's gains a caller nothing, because it can't be passed to any method. The server derives it deterministically from `(principal, delivery.url, name, arguments)`, with a truncated SHA-256 as one option. It appears in the `X-MCP-Subscription-Id` header of each delivery and in the subscribe response as `id`.

```jsonc
{ "id": "sub_a3f1c8e2b0d49f7e" }
```